**Q: What are the gotchas when overriding the timeout on a single `createStream()` request with the Claude API's PHP library?**

There are two. First, the key in the per-request `requestOptions:` is `'streamingTransporter'`. The Claude API PHP SDK ignores `'transporter'` there. Second, the Guzzle client you supply needs `'stream' => true`:

```php
use GuzzleHttp\Client as GuzzleClient;

$options = [
    'streamingTransporter' => new GuzzleClient(['timeout' => 5.0, 'stream' => true]),
];
```

Pass that array to `createStream()` as `requestOptions: $options`. Set up this way, the 5 seconds limit only the wait for the response to start. Leaving out `'stream' => true` causes two problems at once: you receive nothing until the complete response has arrived, and the timeout applies to the entire stream.